A highway department owns three laptop models of different ages, and its engineers plan to use Cowork in Claude Desktop. Farah, the IT administrator, wants to learn before the Claude for Government rollout whether the oldest model is up to it.

Some Claude Desktop features use a virtual machine, and Cowork needs the Windows feature called Virtual Machine Platform. Before rollout, Farah enables Virtual Machine Platform on each Windows device and restarts the device.

For the hardware question there is a readiness check, which she downloads from the Claude for Government documentation. Running it on one device confirms that the hardware model can run the virtual machine. Farah runs it once on each of her three models. Enabling the Windows feature and restarting is still required on every device.